# Reply to a Slack administrator planning changes to Claude Tag

> We are reorganizing Slack next month. Which changes affect the Claude Tag transcripts we pull through the Compliance API, and can those transcripts stand in for the old channel history?

Claude Tag session transcripts have no default retention period, so left alone they are not on a default timer. Four events delete them:

1. A channel is removed from Claude Tag (apart from what a channel removal leaves).
2. A channel is deleted in Slack.
3. The Slack workspace or the Enterprise Grid is disconnected.
4. The Slack app is uninstalled from a workspace.

One change that sounds similar is harmless to transcripts: taking the organization-wide installation off an Enterprise Grid does not delete them. Check the wording of each item in your plan, because *disconnecting* the Grid and *uninstalling from a workspace* both do.

Sequence matters because a deletion is final as far as the Compliance API is concerned. The remote session endpoints, which serve Claude Tag sessions to Claude Enterprise organizations, no longer return a session once it is deleted, and the transcript cannot be recovered through the API. Export every transcript you must keep first, and only then remove the channel or disconnect the workspace. The export itself is safe to run at any time, since the session endpoints are read-only and have no delete operation for local or remote sessions.

On your second question, the answer is no. Claude does not receive every Slack post, so a transcript can lack posts that were made in the channel. If you need every post, keep your Slack history as well as the exported transcripts.